**Missing type names in plugin error handling**

A developer on a tools team uses one of Anthropic's SDK libraries to call the beta plugins methods. Her code handles cases such as a plugin name that is already in use or a scan that has not finished. After an SDK update, the build cannot find the error types that she imports.

The explanation appeared in the 2.20.0 release notes of Anthropic's `ant` CLI (2026-12-14), which added plugins and plugin marketplaces outside beta. For beta callers of the SDK libraries, the error and details types for six errors lost their `Beta` prefix and moved out of the beta namespace: `plugin_name_taken`, `registration_pending`, `scan_failed`, `scan_pending`, `skill_name_taken` and `unsupported_charset`.

She should import those types from outside the beta namespace under their unprefixed names. Plugin types that were nested under each use also became shared named types, so references to the nested versions need updating too.